The smallest definition that gives a coding agent's executor model (the one writing the code) a higher-intelligence model to consult has just three keys, all strings. On the Claude Messages API they are `type` set to `"advisor_20260301"`, `name` set to `"advisor"`, and `model` set to the ID of the consulted model. That entry is the beta advisor tool. Add `max_uses`, `max_tokens` or `caching` only when you want them. In the Python SDK:

```python
import anthropic

client = anthropic.Anthropic()
response = client.beta.messages.create(
    model="claude-sonnet-5",
    max_tokens=16000,
    betas=["advisor-tool-2026-03-01"],
    tools=[{"type": "advisor_20260301", "name": "advisor", "model": "claude-opus-5-6"}],
    messages=[{"role": "user", "content": "Write a rate limiter in Go."}],
)
```